**Questions and answers on retrieving plugin usage through the Claude API**

*Which request returns plugin usage figures for an organization?*

The request is `GET /v1/organizations/analytics/plugins`. Anthropic's API reference calls this operation Get Plugin Usage and files it under organization analytics.

*Is the endpoint in beta?*

Yes. Get Plugin Usage appears in the beta part of the Claude API reference on platform.claude.com, on a page titled Plugins.

*Does it cover installs or invocations?*

It covers both. A developer who wants to see how much a plugin was installed and a developer who wants to see how much it was invoked (called into use) send a request to the same path.

*How is the usage broken down?*

Get Plugin Usage reports per plugin. The install and invocation usage that comes back is attributed to individual plugins.

*What span of time does it report on?*

The reporting period is a given day, so the per-plugin install and invocation usage describes activity on that day.

*Will all the results arrive at once?*

The endpoint supports pagination, the practice of splitting a list of results across several pages. Code that calls `GET /v1/organizations/analytics/plugins` should allow for a day's per-plugin results spanning more than one page.